**Pre-merge checklist: how tightly does this federation rule match?**

Workload Identity Federation lets a workload exchange a token from an issuer for a short-lived Claude API access token. A federation rule (`anthropic_federation_rule` in Anthropic's Terraform provider) decides which tokens qualify. Ask these questions before approving one.

- [ ] **Do the `claims` single out the workload?** Look for the repository, its owner, the branch or environment, and the event that launched the run.
- [ ] **Are IDs used where available?** A name freed by a rename or a deletion can be reused by someone else, so ID-bearing claims are preferable.
- [ ] **Is the issuer shared among many customers?** A hosted CI service's issuer is. Each rule on such an issuer must name your own organization, project or repository on that platform, or tokens from all of its customers would be accepted. For GitHub Actions, identify the repository with the `repository_id` claim.
- [ ] **Is anyone counting on the API to catch an unscoped rule?** It rejects them on certain shared issuers, GitHub Actions and GitLab.com among them. For other issuers, don't depend on that check.
- [ ] **If `subject_prefix` is set, is the subject format stable?** Use the field when the issuer always writes the subject the same way. GitHub Actions writes it in more than one format, which is a reason to match claims there. The prefix should cover your organization or project plus the branch or environment.
- [ ] **Does the prefix end as intended?** With no trailing `*`, it has to equal the entire subject.
- [ ] **Is `audience` justified?** Leave it unset unless the workloads mint tokens with a custom audience.
- [ ] **Is the reach one workspace?** Choose `workspace_id` over `applies_to_all_workspaces`, except when the rule has to apply to every workspace in the organization.